A freelance integrator stored a login token for a client's tool server, yet the agent connects to that server without being signed in. She compares the two addresses she typed and notices they are not identical.

Claude Managed Agents authenticates MCP servers through vaults, which hold third-party credentials. A credential is used when its `mcp_server_url` points at the same server as the agent's `mcp_servers[].url`; with no match, the connection is unauthenticated. Both URLs are normalized first, so host case, a default port and a trailing slash make no difference. A different path, subdomain or non-default port does.

```
agent url:   https://mcp.example.com/mcp
matches:     https://MCP.example.com:443/mcp/
no match:    https://mcp.example.com/v2
no match:    https://eu.mcp.example.com/mcp
no match:    https://mcp.example.com:8443/mcp
```

A credential's key is immutable, so correcting `mcp_server_url` means archiving the credential and recreating it.